**If I forget to list a regulator during setup, the regulatory-legal plugin's feed won't catch its updates, right?**

Right. Part 1 of the `/regulatory-legal:cold-start-interview` skill in Anthropic's claude-for-legal repository builds the watchlist, the list of regulators you want monitored, and is estimated at 2-3 minutes. That list feeds `/regulatory-legal:reg-feed-watcher` and the `reg-change-monitor` agent, and the feed only pulls from regulators on it. Anything from a regulator you left off is invisible to the plugin until you paste it in yourself through the policy-diff command:

```
/regulatory-legal:policy-diff
```